**Am I right that the Vaadin Skills plugin for Claude is just a bundle of skills, with no way to look up current Vaadin docs?**

No, that is mistaken. Alongside its skills, the Vaadin Skills plugin includes the hosted Vaadin MCP server. In the plugin's list of contents it appears as an entry named Vaadin that connects to mcp.vaadin.com. The purpose of that server, according to the Claude marketplace listing, is current documentation and API lookup. So the plugin has two kinds of content: skills for tasks such as theming and form layout, and a connection to a hosted server for looking up Vaadin documentation and APIs.